**The IRC's Burkina Faso pilot and interest beyond health**

The International Rescue Committee's (IRC) Claude Enterprise health dashboard pilot in Burkina Faso drew interest from other parts of the organization. According to Anthropic's customer story, the IRC's nutrition and economic recovery teams asked for the same approach to visualization, in which Claude is used to build an offline HTML dashboard that staff load with local Excel files. At the time of the story, the regional measurement advisor was also planning to deploy dashboards to other countries in West and Central Africa.